An engineering manager knows her developers are attached to their editors and will resist any AI rollout that forces them into a new environment. She wants to know how a large company avoided that fight.

Anthropic's customer story says TELUS chose Claude for two reasons: its seamless integration into existing workflows and its strong instruction-following capabilities. Developers at the Canadian communications technology company could use Claude inside tools they already preferred, such as GitHub Copilot, Cline and VS Code. Justin Watts, Distinguished Engineer at TELUS, explained the thinking: "Developers don't want to abandon the tools they already love and switch to something completely new. Claude enhances these existing tools, making them more powerful without disrupting the creative process." The approach TELUS took was to bring the model to the tools its developers already had.